**Q: A colleague on our admin team told me that Claude's IP Allowlist API is read-only, so we could look at our list but not change it. I'm fairly new to all this. Is that right?**

No, the IP Allowlist API does more than read. According to Anthropic's changelog entry of Dec 9, 2026, an organization can both read and replace its IP allowlist, the list of IP addresses it permits, through the Admin API. Those are the two operations that the announcement names.

Two conditions apply. The API is in beta for eligible Claude Enterprise and Claude Console organizations. Anthropic also warns that the IP Allowlist API may change during the beta.